**Q: We're a small billing office. Is there some way to get Claude to work with real diagnosis codes instead of me pasting them in from a reference book?**

Yes, through the ICD-10 connector, which appears in Claude's connectors directory under the name "ICD-10 Codes". Once connected, it gives Claude access to the 2026 edition of two code sets: ICD-10-CM for diagnoses and ICD-10-PCS for procedures. With it, a healthcare organization can search for codes, validate them, and explore the coding hierarchies required for HIPAA-compliant billing and clinical documentation. The integration depends on Claude's ability to use remote connectors. You might start with a prompt like "Search for diagnosis codes related to hypertension with chronic kidney disease."